**Q: I assumed Anthropic's Claude Duet webinar was for engineers, since it's about an agent. Did attendees need a technical background?**

They did not. Anthropic stated "No technical background needed" for "Meet Claude Duet: Your Proactive Agent for Work," the live webinar it scheduled for Dec 17, 2026. The intended audience was defined by workload: anyone with a lot on their plate who wants to make room for their best work. That matches the product itself, since Anthropic describes Claude Duet as an app for busy professionals in which Claude acts as a proactive agent that comes to the user first.